**The bundle rewrite in the `build-mcp-app` scaffold**

The `build-mcp-app` scaffold (`mcp-server-dev` plugin) inlines the ext-apps browser bundle into a widget's HTML in three moves. It reads the resolved `app-with-deps` file with `readFileSync`, turns the file's trailing `export{...}` statement into a `globalThis.ExtApps={...}` object, and substitutes the result for a placeholder. A comment in the scaffold calls bundling mandatory, since the iframe CSP (content security policy) blocks CDN script fetches.

```typescript
const bundle = readFileSync(
  require.resolve("@modelcontextprotocol/ext-apps/app-with-deps"), "utf8",
).replace(/export\{([^}]+)\};?\s*$/, (_, body) =>
  "globalThis.ExtApps={" +
  body.split(",").map((p) => {
    const [local, exported] = p.split(" as ").map((s) => s.trim());
    return `${exported ?? local}:${local}`;
  }).join(",") + "};",
);
const pickerHtml = readFileSync("./widgets/picker.html", "utf8")
  .replace("/*__EXT_APPS_BUNDLE__*/", () => bundle);
```